High-quality outputs and "a much wider range of those outputs as well" appeared during one weekend of testing, in what Nikhil Mathew called "a visceral moment." By his account the score was the highest his company had reached on its internal design eval. It followed system prompt refinement done with Anthropic's team, using techniques from Anthropic's frontend design research to move Claude away from default design patterns. Mathew is CTO of Mutiny, a sales-asset startup that made Claude Opus its default model.